**From request to report: one run of an async tool loop (Claude Messages API, Python)**

Async tools let Claude continue a conversation while a slow tool works in the background. Only certain models support them, and the SDK's tool runner does not, so the application calls the Messages API in a loop of its own. Such a loop has four duties. It gives a slow call an immediate running result, which says that the work has started. It holds a call to the `wait` tool, leaving it unanswered until work finishes or a time limit passes. It delivers late results, the outcomes that arrive after a call's first answer. It ends every call whose work it stops. It also keeps going if Claude ends its turn with work still in progress.

Anthropic's Python tutorial program exercises these duties with `claude-opus-5-6` and a stand-in tool, `run_tests`, that sleeps for 10 seconds. The program prints each `text` block. Typically the model calls `run_tests`, perhaps remarks that the tests are under way, and then waits, either through `wait` or by ending its turn. The loop handles both. After the pause comes the report of the failed test, worded differently on each run.

The fourth duty rests on the program's last four lines:

```python
try:
    run_loop()
finally:
    end_running_calls()
```

Here `run_loop()` sends the requests and `end_running_calls()` closes unfinished calls. Because the second sits in `finally`, it runs after a normal finish, a failed request or an error in the middle of a wait.

Two other endings have known remedies. The line `Claude stopped early: max_tokens` calls for a larger `max_tokens` in the loop and another run. An exit with a 400 error calls for finding its message in the documented async tool errors.